**Message threads versus Managed Agents session threads**

Message threads (beta) exist only on the Claude Messages API, where the `thread` request field keeps a conversation on the server for a short time. They are a different feature from session threads, which live inside a Managed Agents session and have their own endpoints. A message thread has no management API: there is no call to list, read, or delete one.